Before approving a project, a cloud architect at a university wanted a list of every Google Cloud service that a proposed gateway setup would touch. The reference deployment for Claude Gateway on Google Cloud, kept in `examples/gateway/gcp` of the anthropics/claude-code repository, names its parts directly:

- Cloud Run or GKE
- Cloud SQL for PostgreSQL
- Secret Manager
- service-account auth to Agent Platform

Agent Platform, formerly called Vertex AI, is the upstream in this design, and the gateway authenticates to it with a service account. Cloud Run and GKE are alternatives, so the architect needed to choose one of the two. He also noted on his review that the files are a working example rather than a supported production deployment and are meant to be adapted to the user's own environment.